**Q: I assume the `first-run` skill in the computer-use-best-practices demo just fires off all the setup commands in a row and reports success. Right?**

No. That skill, part of Anthropic's claude-quickstarts repository, tells Claude to be conversational and to pause for confirmation between phases. The stated goal is that the user understands what each step does, "not just that the commands succeed." The opening phase is a short orientation in which Claude explains the plan: it will check the user's setup, run one safe browser-only task that does not touch the mouse or keyboard, and then open the trajectory viewer so the user can see what the model saw.